**I'm new to having a coding agent write my end-to-end tests, and they keep coming out flaky. Does the Checkly plugin for Claude offer any help with Playwright itself?**

It does, through a skill named `playwright-best-practices-for-agents`. This skill ships in the Checkly plugin in the Claude marketplace, and its listing describes it as "agent-first best practices" for Playwright tests in TypeScript/JavaScript. Four activities are named: writing tests, structuring them, debugging them and stabilizing them, and the last two bear most directly on flaky results. The guidance is built around Playwright's agent CLI, the command-line tool called `playwright-cli`. The plugin's other skill, `checkly`, covers monitoring checks through the separate Checkly CLI.